**Q: Where would I look to see whether one eval case has been improving over several rounds of tuning my Claude app?**

Open `trajectory/scores.tsv`. In an eval hill-climbing flow, that file tracks how each case has moved across every prior round. It complements `results.jsonl`, which gives each case's score on every metric. When briefing the analyzer, the subagent that proposes the next change, filter both files down to their train rows first. The analyzer receives those rows together with the previous round's train-split trace files, and it gets no test rows from either file. With that input it can see per-metric scores, round-over-round movement and the transcripts behind them, all restricted to the cases it is allowed to study.